**What counts as a pass for a single fix? I stopped stripping a per-turn reminder and want proof before moving on.**

Use the pair diff. Rerun `prefix_diff.py` on the first-break pair, the two requests where the conversation first lost thinking blocks under the Claude API's preserved-thinking check (on Claude Opus 5.5, for instance). Before the fix, your edit had its own attribution line, something like:

```
messages[2] (user) content[1] (text) removed
```

The fix is correct when that line disappears from the output. Other lines may remain, since they belong to other edits with their own fixes. A diff whose line goes to MATCH is kept. One exception applies: if it moves your quality eval, it is recorded and reverted unless it was made for safety.